**Maven settings on a path with a space**

A build engineer's Windows profile folder has a space in its name. He wants sandboxed Maven to use his own settings and notices that the paths offered to him look shortened and carry no quotes.

In the Anthropic Sandbox Runtime's Windows alpha, `windowsProfileReadEnv` returns environment variables that point sandboxed tools at the user's configuration. For Maven 3.9+ it returns `MAVEN_ARGS`:

```
-s <settings.xml> -Dsettings.security=<settings-security.xml>
```

The value has no quotes because `mvn` expands the variable unquoted. A path holding whitespace, or a character the launchers treat specially, is given by its 8.3 names instead. Where no such name is free of those characters, the variable is withheld, and `srt-win profile status` explains why under `env_withheld`.

On a Maven older than 3.9, he needs to put `-s` on the command line.